Redrawing is how Claude adjusts an interactive visual that it has built in a Claude.ai chat. When the first version is close but missing something, the user says what to change and Claude redraws it. Typical requests include a second variable, a simpler version, or a toggle for a concept that the first pass skipped. The back-and-forth is how the user reaches a version that fits the idea they are trying to get a feel for.